Pull requests are piling up for the maintainer of a payments library, and each needs several unrelated kinds of inspection before one combined verdict. Anthropic's April 2026 article on multi-agent coordination patterns uses automated code review to illustrate the orchestrator-subagent pattern, which is defined by hierarchy. A lead agent, the orchestrator, plans the work, may handle some subtasks directly, dispatches others to subagents, and synthesizes their results into a final output. In the review example, checks for security vulnerabilities, test coverage, code style and architectural consistency each go to a specialized subagent, because each check is distinct, requires different context and produces a clear output. The orchestrator collects the results into a unified review. Anthropic recommends the pattern when task decomposition is clear and subtasks have minimal interdependence.